**Streaming, social, playlist, audience and chart figures for millions of artists and tracks**

Millions of artists and tracks is the scale claimed by one music plugin listing in the Claude marketplace. For that catalog, the listing promises chart rankings, audience geography, playlist placements, social metrics and what it calls "Real streaming numbers". These claims are made on the claude.com marketplace page for the plugin named Viberate music data, which brings music industry data inside Claude.